New wording alone can alter a security control's result. Each entry returned by the Compliance API endpoint `GET /v1/compliance/organizations/{organization_id}/security_posture` has a `current_value`, such as `Off` for directory sync (SCIM). Once Anthropic rewords a current value, a risk that was accepted on that value is not in effect. When a control drops out of the `passed` rating, compare its `current_value` text with a response that you saved earlier, because a rewording takes a Security posture accepted risk out of effect.